**How do I get my Skills API code off the beta? First step, please.**

Stop sending the `anthropic-beta: skills-2025-10-02` header. The Skills API, which manages Agent Skills (folders of instructions, scripts, and resources that extend Claude), is out of beta and needs no beta header. If you use an Anthropic SDK, switch from the beta namespace to the regular one:

| Language | Before | After |
| --- | --- | --- |
| Python, TypeScript, Ruby | `client.beta.skills` | `client.skills` |
| C#, Go | `client.Beta.Skills` | `client.Skills` |
| Java, Rust | `client.beta().skills()` | `client.skills()` |
| PHP | `$client->beta->skills` | `$client->skills` |

Removing the header changes the response shapes, so plan to update field names, stored versions, and delete calls as well. Migration is optional: requests that still send the header keep working and keep getting beta shapes.